A manual loop and the tool runner are two ways to run tool use with Claude, and they differ in how much control the application keeps. With the tool runner, a beta helper in Anthropic's SDKs, a tool executes automatically whenever Claude calls it, and the SDK manages the exchange. With a manual loop, the developer's own code handles tool calls, tool results, and the conversation. Pick the manual loop when the application needs human-in-the-loop approval, custom logging, or conditional execution. Otherwise the tool runner saves writing that code.